**Human oversight of Claude vision output**

Human oversight is the condition attached to two categories of Claude vision work: tasks that require perfect precision and sensitive image analysis. Claude should not be used for either without a person supervising. The broader rule is to review and verify Claude's image interpretations carefully every time, with particular care in high-stakes use cases. It holds for all Claude models with vision, including Claude Opus 5.6.